The staleness step of `modernize-status`, in the Code Modernization plugin, flags any artifact older than one it derives from. A brief older than `ASSESSMENT.md`, `topology.json` or `BUSINESS_RULES.md` no longer reflects discovery, so `brief` should be rerun. The same fix applies to an uplift's brief that is older than `DELTA_CATALOG.md` or has no catalog. If `TOPOLOGY.html` is older than `topology.json`, the render step of `map` should be rerun. A `TRANSFORMATION_NOTES.md` older than `BUSINESS_RULES.md` means the module may not implement the latest rules, and such modules are listed.